A volunteer coordinator who doesn't write code wants Claude to build a fuller scheduling tool in Claude.ai, and he has heard that there is a way to get more complete apps. Anthropic's November 12, 2025 article "Improving frontend design through Skills" gives two steps for trying its web-artifacts-builder skill. The user first enables the skill. Then, when building artifacts (the interactive, editable content that Claude displays alongside the chat), the user asks Claude to "use the web-artifacts-builder skill". The coordinator would add that phrase to his description of the scheduling tool. The skill guides Claude to build with multiple files and technologies like React, Tailwind CSS and shadcn/ui, and its scripts bundle the result into the single HTML file that a frontend artifact needs in order to render properly.